`wordpress-contact-quote-form-optimizer` belongs to WordPress Lead Generation & CRO - Automations.app, a plugin in the Claude marketplace. The skill optimizes a WordPress contact, demo or quote form for two outcomes, completion and lead quality. It drafts which fields are required and which are optional, where the form is placed using Gutenberg, Elementor or shortcodes, and the form's consent.